A game studio generates long lore entries in bulk from a Java build tool. Its loop assembles one request per character, and the developer tries to turn on a beta feature inside that loop, right beside the model name and token limit.

That is the wrong builder. When creating a beta Message Batch (an asynchronous group of Messages API requests) with the Claude Java SDK, `.addBeta(...)` belongs on the outer `BatchCreateParams` builder. The per-request `Request.Params` builder is for settings such as `.model()`, `.maxTokens()` and `.addUserMessage()`.

```java
import com.anthropic.models.beta.messages.batches.BatchCreateParams;

BatchCreateParams params = BatchCreateParams.builder()
    .addBeta("output-300k-2026-03-24")
    .addRequest(request) // a BatchCreateParams.Request
    .build();
```

The batch is then submitted through `client.beta().messages().batches()`. The beta in this example raises the `max_tokens` cap to 300,000 for batches on supported models, which exclude Claude Opus 5.6 and Claude Sonnet 5.6.